**Azure key bounced when I added it on claude.ai**

*Hey folks, our key lives in Azure Key Vault, and claude.ai answered with "The encryption key couldn't be added." Is that a claude.ai glitch I should wait out?*

It means Anthropic's check on your customer-managed encryption key (CMEK) failed. **Add** on claude.ai runs the same check as **Verify** in the Claude Console, so look through the verification failure causes for your key's service: AWS KMS, Google Cloud KMS, or Azure Key Vault. For Azure, those causes are a wrong organization tag on the key's current version, an unsupported key type or an AES key shorter than 256 bits, a role assignment not yet in effect, and vault network rules that block Anthropic. Waiting is the fix for the role assignment, which can take a few minutes.